**Decision guide: the questions behind Coinbase's choice of Claude**

Anthropic's case study on the cryptocurrency exchange Coinbase says the company chose Claude for performance, multi-cloud flexibility, and robust security features. Multi-cloud here means using the model through more than one cloud platform. The reasoning can be read as four questions, with the answers given by the case study and by Varsha Mahadevan, Senior Engineering Manager at Coinbase.

**What must the system do?** Coinbase faced unpredictable spikes in trading volume and customer inquiries. Its requirements were to automate routine inquiries, support human agents, improve the help center, scale quickly during demand surges, and maintain strict security and compliance standards. Mahadevan said the sudden, intense spikes of the crypto economy called for a solution that put high availability first.

**How much availability is enough?** Mahadevan said Coinbase is committed to achieving 99.9999% availability, because uninterrupted access to funds is essential for customers in its industry.

**Which model performs best, and where does it run?** In Mahadevan's words, "Claude outperformed all competitors in our internal tests, making it the top choice for our needs." These were Coinbase's own tests, and the case study does not name the model version. Mahadevan added that Claude's performance and availability in AWS Bedrock and Google Cloud were key in the decision.

**What does running on several clouds add?** The case study credits the multi-cloud strategy with high availability, effective load balancing, and stronger security through redundancy. It also optimizes performance and cost, since Coinbase manages AI model quotas across the different cloud platforms. Mahadevan said Anthropic's multi-cloud solution exceeded Coinbase's performance benchmarks and met all of its security requirements.